The handler in a music library organizer passes every item of Claude's reply to the shell, including plain explanatory text, and it has no branch for the case where Claude wants a fresh shell.

Replies that use the Claude API's bash tool (`bash_20250124`) need filtering. Only `tool_use` blocks named `bash` are requests to act, and each carries either a `command` or a `restart` flag. In the Python SDK, with `bash_session` as the application's persistent shell wrapper:

```python
for content in response.content:
    if content.type == "tool_use" and content.name == "bash":
        if content.input.get("restart"):
            bash_session.restart()
            result = "Bash session restarted"
        else:
            command = content.input.get("command")
            result = bash_session.execute_command(command)
```

Here `restart()` kills the process, waits for it to exit and starts a new one, and the result is a short confirmation. In the other branch, the command runs in the session and its output becomes the result.